The `limit` query parameter of the Claude API's List Effective Spend Limits endpoint (Claude Enterprise organizations only) caps the number of members on a page, not the number of rows. It defaults to 20 and accepts values from 1 to 1000. All of a member's period rows stay on the same page, so the row count can exceed `limit`.

```bash
curl "https://api.anthropic.com/v1/organizations/spend_limits/effective?limit=100" \
    -H 'anthropic-version: 2026-10-21' \
    -H "Authorization: Bearer $ANTHROPIC_API_KEY"
```